**`ALLOWED_AGENT_IDS` format and validation**

`ALLOWED_AGENT_IDS` is the allowlist setting of the Claude Managed Agents TypeScript MCP server (`managed-agents/mcp-server-typescript` in anthropics/claude-quickstarts). It takes a comma-separated list of `agent_…` IDs and narrows what callers can reach to those agents. When an entry is malformed, through a typo or a stray space-separated value, the server stops with this message:

```
ALLOWED_AGENT_IDS has an entry that is not an agent ID
```

Stopping is deliberate, so that a typo can't pass for a working allowlist.